The `diagnoses` key of `pulse_model.json` sorts breakdown-diagnosis records for the morning-plant-pulse skill in Claude for Manufacturing. `safety_flagged` records lead the page. `blocked_safety_unknown` records form the first list and stay outside every figure and ranking. `matched_to_mes_row` holds records matched, on asset plus start time, to a downtime row from the MES (manufacturing execution system); each carries `matched_mes_row`, and the stoppage is counted once. A record whose safety flag is true or false is already in the rankings, as its own row or on the row it matched.